**Design note: long-term memory history for a multi-language team**

Our agents on Claude Managed Agents use memory stores (beta) for project conventions, and we want to recover a convention as it stood months ago. Each change to a memory is saved as an immutable memory version, but retention is limited.

**Retention.** The platform keeps each version for 30 days after its write. The recent versions of a live memory are an exception and survive at any age, so a seldom-touched memory may show older history. We cannot rely on that for everything, since past versions might be removed after 30 days. The way to preserve a longer record is to export versions through the API, so we will run an export more often than that window.

**Rollback.** With no restore endpoint, we retrieve a still-retained version and write its `content` back using update, or using create if the memory has been deleted.

**Method names.** Services in any language can perform those writes:

- Python, Ruby: `client.beta.memory_stores.memories.update()`, `.create()`
- TypeScript: `client.beta.memoryStores.memories.update()`, `.create()`
- Go: `client.Beta.MemoryStores.Memories.Update()`, `.New()`
- C#: `client.Beta.MemoryStores.Memories.Update()`, `.Create()`
- Java: `client.beta().memoryStores().memories().update()`, `.create()`
- PHP: `$client->beta->memoryStores->memories->update()`, `->create()`
- Rust: `client.beta().memory_stores().memories().update()`, `.create()`
- CLI: `ant beta:memory-stores:memories update`, `ant beta:memory-stores:memories create`

To confirm the result, read the live memory. Go names that method `Get()`, C# names it `Retrieve()`, the CLI subcommand is `retrieve`, and the remaining SDKs use `retrieve()`.